A color and a single sentence of explanation give the headline of an infringement triage memo:

```markdown
**Triage result:** [GREEN / YELLOW / RED — one sentence why]
```

Above that line sits the title "Infringement Triage — [right] (NOT A FINDING)", where the right is Trademark, Copyright, Patent or Trade Secret. At the very top is a work-product header drawn from the `## Outputs` section of `~/.claude/plugins/config/claude-for-legal/ip-legal/CLAUDE.md`. Every mode of the infringement-triage skill in Anthropic's ip-legal plugin (claude-for-legal repository) uses this opening.